**Credential helper in Claude Desktop on 3P: how long can it run, and can I raise the limit?**

Each run gets 60 seconds by default, and you can raise that as far as 600 seconds. The key is `inferenceCredentialHelperTimeoutSec`, which bounds every run of the credential helper, the executable in `inferenceCredentialHelper` that prints an inference token. This configuration allows five minutes:

```json
{
  "inferenceCredentialHelper": "/opt/corp/bin/corp-cred-helper",
  "inferenceCredentialHelperTimeoutSec": 300
}
```

A higher value doesn't extend every kind of run. When Claude Desktop on 3P re-runs the helper to recover a session mid-turn, with the environment variable `CLAUDE_HELPER_CONTEXT` set to `mid-session-refresh`, the timeout is also capped at 20 seconds.